**I inherited old code that overwrites the on-screen text with each streamed chunk from Claude. Now only the last fragment shows. Doesn't every chunk contain the full text so far?**

That describes the format from before Claude API version `2023-06-01`. That version introduced a new format for streaming server-sent events (SSE) in which completions are incremental: each one holds only the new text.

Earlier, cumulative completions:

```
" Hello"
" Hello my"
" Hello my name"
```

Incremental completions, introduced in `2023-06-01`:

```
" Hello"
" my"
" name"
```

Overwriting worked when each completion repeated everything before it. With incremental completions, append each piece to the text you have already received.